**Questions and answers on Super Teacher's use of AI**

**What is Super Teacher?**
It is an AI tutoring platform for elementary schools, run by a small North American company that Tim Novikoff founded. Teachers use it to give personalized instruction in classrooms, and young students across the US get unlimited private tutoring at home. The company uses Claude, through the Claude Platform, for platform development and for educational content creation.

**What does the company want from AI?**
In Anthropic's case study on Super Teacher, Novikoff said, "Our goal with AI is the same as our goal with everything: serving children with high quality private tutoring at home, and differentiated instruction in the classroom." He called AI simply a tool to help achieve this mission.

**Which other models did it try?**
Regular internal hackathons were used to evaluate AI models from Google Research, Meta, OpenAI and others. Novikoff said the company's engineers found that Claude consistently outperformed other models.

**Why did it commit to Anthropic?**
Novikoff cited Anthropic's strong reputation for AI safety and its focus on delivering real value over hype as the reasons the company went all-in. He also noted that "getting started with Claude took us less than a day."

**What did the two companies plan together?**
The case study said Super Teacher was collaborating with Anthropic to transform how AI serves education. Novikoff said he looked forward to building an AI tutor with Anthropic that would fulfill the technology's promise, "not just generating headlines, but delivering meaningful educational experiences that help every child succeed."